**We're building an internal inventory dashboard that only needs to count files and sessions. `AnthropicReadOnlyAccess` sounds perfect, but how much could its credentials really see on Claude Platform on AWS?**

Much more than counts. `AnthropicReadOnlyAccess` is an AWS managed IAM policy that grants `Get*`, `List*` and `CallWithBearerToken`, the action needed to authenticate with an API key. The two wildcards reach the content itself, in every workspace:

- file contents
- skill contents
- batch results
- session conversation history
- memory store contents

For example, `GetFile` authorizes downloading a file's bytes as well as reading its metadata, and `GetBatchInference` covers downloading batch results. If the dashboard should see less, replace the managed policy with a custom policy that lists only the actions it needs.